Camille's Windows app adds a sketch-style look to a presenter's video. She needs a place where frames arrive, and she wants a log line whenever the video starts or stops.

Both needs are met by the delegate class used with the Zoom Video SDK's Raw Data Pipe, the path that hands frames to the app. In the Zoom plugin's Windows Video SDK example, a class derived from `IZoomVideoSDKRawDataPipeDelegate` overrides two methods. `onRawDataFrameReceived(YUVRawDataI420* data)` delivers each frame. `onRawDataStatusChanged(RawDataStatus status)` reports state, and `RawData_On` signals that video has started.

```cpp
class VideoRenderer : public IZoomVideoSDKRawDataPipeDelegate {
public:
    void onRawDataFrameReceived(YUVRawDataI420* data) override {
        if (!data) return;
        // handle the frame
    }

    void onRawDataStatusChanged(RawDataStatus status) override {
        if (status == RawData_On) {
            std::cout << "Video started" << std::endl;
        } else {
            std::cout << "Video stopped" << std::endl;
        }
    }
};
```

The example treats any other status as stopped.